**How do I match a tool's output to the call that triggered it? Is it one to one?**

Match on the ID. In an Inference hooks transcript (Claude Enterprise only), the `tool_use_id` of a `tool_result` block equals the `id` of its `tool_use` block.

The relationship isn't always one to one. With async tools, an application can answer a call right away and send the tool's output after the conversation has moved on. Each of those arrives as its own `tool_result` block with the same `tool_use_id`. Have your AI security server collect them in a list. In Python:

```python
results = {}
for message in frame["messages"]:
    for block in message["content"]:
        if block["type"] == "tool_result":
            results.setdefault(block.get("tool_use_id"), []).append(block)
```

Both ID fields can be `null` when the value isn't known.